# Design note: four control points for an agent built on the Claude Agent SDK for Python

Our support agent pastes customer emails into prompts and then uses tools. These are the controls chosen for it.

**Prompt text.** An email may contain `@path` references or slash commands, which the CLI could act on by reading files or running commands. We set `verbatim_prompts`, added in 0.2.158 and `False` by default, so that messages reach the CLI exactly as written.

```python
from claude_agent_sdk import ClaudeAgentOptions

options = ClaudeAgentOptions(verbatim_prompts=True)
```

The setting covers string and async-iterable prompts in `query()`, `ClaudeSDKClient.connect()` and `ClaudeSDKClient.query()`. It needs CLI 2.1.248+, and on an older CLI a warning is logged.

**Permission callback.** `can_use_tool` is the callback that decides on permission requests. Version 0.2.140 made it work with `query()` and string prompts rather than only with `ClaudeSDKClient`; stdin stays open so that the CLI can send requests over the control protocol. We can therefore stay on `query()`.

**Unreachable safety check.** In auto permission mode, the CLI refuses tool calls that need the safety check when it cannot reach that check. Version 0.2.194 added `ask_when_auto_mode_cannot_check`, which is off by default. We turn it on, so such calls are routed to `can_use_tool` with `context.auto_mode_unchecked` equal to `True` and an operator decides.

**Broken hooks.** The default `on_failure` value on `HookMatcher`, `"continue"`, counts a failed hook callback as no decision. Our guard hooks use `on_failure="block"`, introduced in 0.2.177, so the action is blocked if the callback raises, returns `None`, or returns a value the CLI rejects. The CLI has to support the option, since connecting to an older one with `"block"` raises `CLIConnectionError`.